**Q: I opened Cowork in the desktop app and it's showing "Setting up Claude's workspace...". What is it actually doing to my computer? Is that an error?**

The message is a status update about a download. "Setting up Claude's workspace..." means Claude Desktop is downloading the workspace it uses for running tasks on your computer. Cowork is the mode in which you describe an outcome and Claude works through the steps, such as reading files and creating documents, and this workspace is for the tasks that run locally. Once a local session is running, keep the Claude Desktop app open for the entire task, because closing the app or letting the computer sleep may end the session.